An online shop's Python support bot appends each customer message to a list and posts the entire list to Claude every turn. The team wants to send only what the customer just typed while still building requests themselves.

The Claude API's message threads (beta) fit: turn 1 stores the full conversation, and turn 2 points at the first response's `id`.

```python
client = anthropic.Anthropic()

first = client.beta.messages.create(
    model="claude-opus-5-6",
    max_tokens=1024,
    system="You are a support agent for Acme. Keep replies short.",
    messages=[{"role": "user", "content": "Hi! I have a question about an order."}],
    thread={"type": "create"},
    betas=["message-threads-2026-08-12"],
)

second = client.beta.messages.create(
    model="claude-opus-5-6",
    max_tokens=1024,
    messages=[{"role": "user", "content": "How long does standard shipping usually take?"}],
    thread={"type": "continue", "previous_message_id": first.id},
    betas=["message-threads-2026-08-12"],
)
```

The second call repeats `model`, `max_tokens` and `betas`. It leaves out `system` and `tools`, because the thread keeps the values from the create request, and its `messages` list holds only the new question.